Applying to the Anthropic verification program that matches your use case, or getting in touch with your account team, is how an organization asks for access to Claude Mythos 5.2. The step is needed because the model isn't open to all customers. Only organizations verified through Anthropic's verification programs, such as the Cyber Verification Program, can use it.